**Q: I'm writing a response handler for vault deletions on the Claude API, and I'd like to check that the thing I got back really is a delete confirmation for the right vault. What should I look at?**

Two fields cover that. Calling the beta endpoint `DELETE /v1/vaults/{vault_id}` returns a `BetaManagedAgentsDeletedVault` object. Its `type` is always the string `"vault_deleted"`, so your handler can match on that value to identify a deletion confirmation. Its `vault_id` is the unique ID of the vault that was deleted and starts with `vlt_`, so you can compare it with the ID you put in the request path.

The object also carries an `id` field with the same value, but `id` is deprecated in favor of `vault_id`.